# Help desk reference: Claude Desktop for Windows install failures

Match what the user reports to one of these four entries.

**"Administrator access is required to install Claude with full features"**
This comes from Claude Setup (`ClaudeSetup.exe`), which shows it and exits when the administrator prompt is declined or the elevated install fails. Rerun it with administrator approval. A user who cannot obtain approval is offered the option of installing Claude without Cowork.

**Error 0x80073D28**
The MSIX was deployed per user, for example as an Intune line-of-business app assigned to users or through `Add-AppxPackage` without admin rights. Claude's background service for Cowork's virtual machine registers only under administrator privileges, and the MSIX never installs without it. Run Claude Setup with administrator approval, or provision machine-wide in system context with `Add-AppxProvisionedPackage`.

**"Installation failed: AddPackage failed with HRESULT 0x80073CF6"**
An earlier Claude install or update ended uncleanly and left the package partially registered. Warn the user first: on such a device, the installer's automatic repair removes the old package's local app data, including app settings, the saved sign-in, and any files saved only inside Cowork. Chat history and files in the user's own folders are untouched. Then:
1. Restart the device, since a pending removal often completes at that point.
2. Run the current installer elevated.
3. If the same error returns, contact Support and attach `ClaudeSetup.log` from the user's Temp folder.

**The MSIX doesn't work where AppLocker is in force**
AppLocker policies may restrict packaged apps by default. Allow MSIX packages in the rules, or add Claude Desktop to the allowed applications list. Consult the organization's security policies before changing either.